**Progress-update troubleshooting order for Claude Fable 5.1**

Progress updates are the short notes that Claude Fable 5.1 writes between tool calls about what it just found and what it is doing next. When they are missing, work through the fixes in sequence:

1. Confirm that the client receives the updates at all, since they might simply not be reaching users.
2. Remove prompt instructions that suppress narration.
3. If updates are still too few, add a short system prompt line that says when to write user-facing text and what each update should contain.